**Canopy build plan: multi-user simulation**

Multi-user simulation is how the Canopy build plan represents a team in the JIRA-like app. Multiple users can be created locally, and switching between them simulates a team. Issues can be assigned to different users and filtered by assignee. The plan attaches a caveat: "All users share same browser storage". It appears in `prompts/canopy/BUILD_PLAN.md`, a file in Anthropic's archived `riv2025-long-horizon-coding-agent-demo` repository.